**The display equals the cap, yet the exact total may not**

A dashboard shows 80 cents spent on a Claude Managed Agents (beta) session whose budget is also 80 cents. The true total could be slightly under or over, by as much as half a cent, and the platform enforces the budget on that unrounded amount. The number on the dashboard comes from `list_cost`, which sessions and their events round to the nearest whole cent.